**Q: Is there a one-liner for the debris that a failed install attempt left behind? I'm cleaning up a compromised Claude Enterprise MCP tunnel on Kubernetes, and the setup Job still shows up.**

Yes. When a failed setup Job or its pods remain after you delete the credential Secrets, this removes the Job and its objects:

```bash
kubectl delete job,sa,role,rolebinding,netpol -n mcp-tunnel \
  --field-selector metadata.name=mcp-tunnel-setup
```

An install with another install name uses that name in place of `mcp-tunnel`.

On Argo CD, an object can stay after the command. In that case, remove its `argocd.argoproj.io/hook-finalizer` finalizer, for example with `kubectl edit`. Run `kubectl -n mcp-tunnel get pods,secrets` to see what is left. Only renewal pods that stay on Argo CD are acceptable.